**YAML beginner here. For an MCP tunnel in Claude Enterprise, do I type `upstream.tls.ca_file` literally as a key? My proxy config already has an `upstream` block.**

Read each dot as one level of nesting, and add to the block you already have instead of creating a second one. With a placeholder path, the setting looks like this:

```yaml
upstream:
  tls:
    ca_file: /path/to/ca-bundle.pem
```

On Docker Compose, this belongs in `config/mcp-proxy.yaml`. In chart values, it sits under `gateway.config`.

All routes share these proxy settings. A change that you make so the proxy can connect to your OAuth authorization server applies to your MCP servers as well, so keep whatever those servers need.